**Process steps for a short story**

Process steps give Claude a sequence to follow in place of jumping straight to writing. For a story about a character who discovers a hidden talent, the Claude Academy course Building with the Claude API offers this sequence:

1. Brainstorm three talents that would create dramatic tension
2. Pick the most interesting talent
3. Outline a pivotal scene that reveals the talent
4. Brainstorm supporting character types that could increase the impact